By hand, a developer building a solar installer's quote agent has started writing four routines: fetch the agent's skills, execute its tool calls, send results back, and finish up. His handler already claims jobs from the queue.

The Claude Managed Agents SDKs (beta) do this work in one method. It is `handle_item()` in Python, `handleItem()` in TypeScript and `HandleItem()` in Go. Given one claimed work item from a self-hosted environment, the method downloads skills, runs tool calls, posts the results back, and returns. In Python, with `work` as the claimed item:

```python
await client.beta.environments.work.worker(workdir="/workspace").handle_item(
    work_id=work.id,
    environment_id=environment_id,
    session_id=work.data.id,
    environment_key=environment_key,
    work_secret=work.secret,
)
```

Developers on Claude Models on Google Cloud (Anthropic managed) are the exception: they implement their own worker instead of using the CLI or SDK worker.